The citations feature of the Claude API grounds Claude's responses in supplied documents and returns the exact passages behind its claims. In terms of data handling, citations is eligible for HIPAA readiness. Its HIPAA status is listed as "Eligible", and the endpoint to which that status applies is `/v1/messages`, the endpoint of the Messages API.